The Admin API route to a Google Cloud Storage bucket for Enterprise Frontier Safeguards (beta) customer-owned storage has five stages, taken in this order:

1. Register the bucket.
2. Download `customer-bucket-setup-gcs.tf` from the Claude Console.
3. Run `terraform init`, then `terraform apply`.
4. Give the grants 10 minutes to take effect.
5. Activate the bucket.

Teams that set up entirely in the Claude Console finish differently. They wait the same 10 minutes after the apply, click **Test setup**, and then wait until it shows **Ready**.